**Q: How many arguments can `anthropic.NewUserMessage` take? I'm doing retrieval-augmented generation with Claude in Go and need both a fetched passage and the question in the prompt, with citations.**

One call holds both. In the Anthropic Go SDK, the pattern for cited answers passes two content blocks to `anthropic.NewUserMessage(...)`. The first is a search result block, which carries the passage that your retrieval step found. The second is an ordinary text block with the user's question.

```go
msg := anthropic.NewUserMessage(
    anthropic.ContentBlockParamUnion{OfSearchResult: &anthropic.SearchResultBlockParam{
        Source:    "https://docs.example.com/auth",
        Title:     "Authentication",
        Content:   []anthropic.TextBlockParam{{Text: "Send the API key in the Authorization header."}},
        Citations: anthropic.CitationsConfigParam{Enabled: anthropic.Bool(true)},
    }},
    anthropic.NewTextBlock("How do I authenticate?"),
)
```

Put `msg` in the `Messages` slice of `anthropic.MessageNewParams`. The cited text comes back on the `Citations` field of each response `TextBlock`.